`budget_tokens` is the token budget in the Claude Haiku 4.5 setting `"thinking": {"type": "enabled", "budget_tokens": 8000}`. Claude Haiku 5.5 answers any `thinking` value of the form `{"type": "enabled", "budget_tokens": N}` with a 400 error. The migrated Messages API request uses adaptive thinking, and `output_config.effort` sets how much the model thinks:

```json
{
  "model": "claude-haiku-5-5",
  "max_tokens": 16000,
  "thinking": { "type": "adaptive" },
  "output_config": { "effort": "medium" },
  "messages": [{ "role": "user", "content": "..." }]
}
```

The `medium` level here is one example of an effort value.